**Checking what one agent tells another**

Ines coordinates several agents in Claude Code and wants the instructions passed between them examined without reading each one herself. Auto mode does this. Outside Code Mode, its classifier model reviews the messages that Claude sends to another agent with the `SendMessage` tool before Claude Code delivers them. The review requires Claude Code v2.1.222 or later, and it also runs in plan mode while the classifier reviews commands there.

Her own configuration can bypass the check. A message can skip the review if an allow rule matches `SendMessage`, or if a `PreToolUse` hook returns `"allow"`. To keep messages under review, Ines confirms her version, removes any allow rule matching `SendMessage`, and makes sure her hooks don't return `"allow"` for those calls.